**A teammate told me only tools and MCP servers can be changed after a session starts. So I'm stuck with the title and budget I picked at the beginning?**

Your teammate's rule is narrower than it sounds. In Claude Managed Agents (beta), the limit to `tools` and `mcp_servers` concerns the agent-configuration fields, the group that also contains `model`, `system`, and `skills`. A session's `title`, `metadata`, and `budget` are outside that group, and they have their own session-update paths.

Treat these as two kinds of change. Altering what the agent can use mid-session goes through the `agent.tools` and `agent.mcp_servers` arrays. Changing the title, metadata, or budget follows the update path for that field. If you change a budget, its amount is expressed in cents, so "500" means $5.